**Token validation on the MCP server**

Token validation comes before any action on an MCP server that receives access tokens obtained through workload authorization grants, the JWTs signed by a self-hosted Claude Managed Agents deployment. The server either verifies or introspects the token on each request, and it checks four things: issuer, expiry, scope and audience. It also keeps tokens out of tool results and tool descriptions.